**`limits.memory`, `--memory` and `mem_limit` for Claude Code self-hosted runners**

`limits.memory` on Kubernetes, `--memory` on Docker and `mem_limit` in a Compose file each set a container's memory limit. For a Claude Code self-hosted environment, in public beta on Team and Enterprise plans, run one runner per container at `--capacity 1` and set the matching option to one session's memory. Keep the sum of the containers' limits below the host's memory. When the host itself runs out, the kernel can kill processes anywhere on the host.